A general counsel asks Claude to prepare the directors' sign-off for winding down the company, with signatures planned for next month.

Under the written-consent skill in the corporate-legal plugin of Anthropic's claude-for-legal repository, winding down is a review-flag action, meaning a major one-off. The skill tells Claude to show this warning before drafting, with the action type filled in:

> ⚠️ **Outside counsel review recommended.** This looks like [action type], which is a major corporate action where a precedent-adapted draft may not be sufficient. Consider having outside counsel review before circulation. Want me to proceed with a draft anyway?

The warning exists because a draft adapted from an earlier consent may fall short for an action of this size. It is not a block, so she can confirm and continue. A separate hard stop applies when a major action is combined with a request for same-day signature.